**A `managed-mcp.json` server that started loading after an upgrade**

A literal server in `managed-mcp.json` that an allowlist had been filtering out began loading once Claude Code was upgraded to 2.1.259, released September 2, 2026. Blocking it again called for `deniedMcpServers`. The reason was that the allowlist had been limited to MCP servers added by users, and that allowlist setting is `allowedMcpServers`.